**Proxy variables: `HTTPS_PROXY` and its relatives**

The variable `HTTPS_PROXY`, along with related ones, points sandboxes of self-hosted Claude Managed Agents to the egress gateway, `cma-egress`. Because an enabled gateway is the only route from a sandbox to the internet, a program has to read these variables to connect anywhere. Java tools such as Maven and Gradle don't read them and therefore reach nothing.